Judging whether a table can be trusted involves four questions: how much of each column is filled in, whether values agree with each other and with business rules, whether values look accurate, and whether the data is current. In the data analyst plugin from Anthropic's knowledge-work-plugins repository, these map to a completeness score, consistency checks, accuracy indicators and a timeliness assessment. Together the four make up the Quality Assessment Framework of the `/explore-data` skill.